**Sign in again** is a button that Claude Desktop shows when it is connected to Claude for Government and the user's Claude for Government session has ended. It comes with a message such as **Your session has expired** or **Couldn't verify your sign-in**. An ended session can also make a device that was already set up open to the sign-in screen. In each of these cases, the user needs to sign in again.